Claude Opus 5.5 has token prices, cache reads included, that are each twice those of Claude Sonnet 5.5. A more capable model can complete a task with less work, though, which offsets much of that premium. On Anthropic's SWE-bench Pro subset, Opus 5.5 at `low` effort solved 87.4% of tasks at $0.12 per solved task. Sonnet 5.5 at its default `high` effort solved 87.6% at $0.11. The scores matched inside run-to-run noise, and the cost gap was about 7%.